**Q: Claude Code printed something about restoring a file from a backup when I started it. What happened, and is there a setting tied to it?**

Claude Code can fall back on a backup of its configuration, and it reports the outcome with one of two messages:

- `Restored <path> from <backup>` means Claude Code restored the file at `<path>` from the named backup.
- `Claude Code couldn't restore <path>, so this run uses a backup` means the restore failed, and the current run relies on a backup.

The difference matters: in the second case the file at `<path>` was not restored, and the message speaks only for this run. The variable related to this behavior is `CLAUDE_CODE_RESTORE_CONFIG_FROM_BACKUP`.